The noise rule for a hillclimb results page beyond `report.html` requires plain words placed close to the number. Either the interval or the phrase "within noise" goes right beside the score that it qualifies. Emphasis is restricted as well: colour and bold are used only for changes that clear noise, so any other change is left unstyled. A hillclimb here is the round-by-round improvement of a Claude app against an eval.